At a shipping office that still runs an earlier version of Claude Desktop, a clerk opens last week's conversation about customs wording and can't continue it. Starting a fresh one fails too. The office's administrator had tidied the configuration the day before.

This deployment of Claude Desktop on third-party (3P) has `desktopHome` unset and Unified Claude, the combined chats-and-tasks experience, off. In that state the key `chatTabEnabled` makes Chat available, and its default is off. The app refuses to start or continue a Chat conversation unless the key is `true`. Conversations created before an admin turned the key off are refused as well.

Setting `chatTabEnabled` to `true` makes Chat available again. The key doesn't apply everywhere: Claude Desktop ignores it when Unified Claude is on and when `desktopHome` is set to `off`.